So that tier assignments rest on evidence from the lesson at hand and can change while it is running, a differentiated science plan carries a compact callout box in its header with flexible-grouping language. Revisions draw on a concrete prompt given mid-lesson or at the end, such as an exit ticket or a claim-evidence-reasoning (CER) check, written into the phase where it happens. An instruction to "circulate and observe" is not accepted as that prompt. Anthropic's `k12-lesson-differentiation` skill requires both this formative check and the grouping language under rule R5.